The recorded chart version and digest are what you upgrade at when rerunning setup for a Helm-installed Claude Enterprise MCP tunnel, once `certificates.caSecret` names the Secret with your own new certificate authority (CA):

```bash
helm upgrade mcp-tunnel \
  oci://us-docker.pkg.dev/anthropic-public-registry/charts/tunnel:<chart-version>@<chart-digest> \
  -n mcp-tunnel \
  -f values.yaml \
  --set setup.force=true
```

On Argo CD, skip this command: run one full sync with `setup.skip: false`, then restore `true`. Be aware that this step puts the new certificate in service, which `helm rollback` doesn't undo.